Every time it runs, a ski resort developer's helper in Claude Code downloads a snow report from a third-party website and turns it into copy for the lift-status page. He wrote the helper himself, so he considers it safe.

The helper is an Agent Skill, a reusable package of instructions and code for Claude, and Skills that fetch data from external URLs carry particular risk. The fetched content might hold malicious instructions. Authorship doesn't remove the problem, because even a trustworthy Skill can be compromised when its external dependencies change over time, and he doesn't control that website. The exposure is real in Claude Code, where Skills have the same network access as any other program on the computer. Skills on the Claude API, by contrast, have no network access. When reviewing the Skill, he counts the outside URL as a risk of its own.